**When nightly cleanup takes the login with it**

Greg administers a call center. Agents work on virtual desktops that reset after every shift, and supervisors use a browser configured to wipe itself on close. Both groups must log in to Claude in Office daily.

Claude for M365 keeps its sign-in in storage on the device, and both setups probably discard that storage. In the browser, a setting or policy that clears site data on exit, or one that uses temporary profiles, is likely to remove the sign-in every time the browser closes. On desktop, the likely culprits are a virtual desktop that does not keep the user profile and any cleanup that deletes Office's add-in storage.

Greg should review the browser policy for the supervisors. For the agents, he should check whether the virtual desktop retains the profile and whether a cleanup job touches Office's add-in storage.